**Ask the platform engineer: "I was told these savings were free, so why is my app slower?"**

*I run a recipe assistant on the Claude API. I applied the cost levers that are supposed to be harmless, moved requests to batch processing, and now users wait longer. Should I undo everything, caching included? — Hungry in Lisbon*

Dear Hungry,

"Free" describes output quality. Five levers cut the bill while leaving quality where it was: prompt caching, input-token hygiene (a prompt audit is part of it), loop hygiene, output-token hygiene and batch processing. You were right to reach for these free wins first. The label makes no promise about speed, though, and several cost levers add latency. Batch processing adds it above all, which makes it your first suspect. Re-running failed tasks at higher effort also lengthens the wait, in case you have tried that.

Leave prompt caching alone. It is a free win that goes in early and stays on permanently.

Since you care about both the bill and the wait, report seconds beside dollars for each change you make. Do that per traffic class: the chat your users watch and any nightly job you run are different workloads even on one API key.

Then pick your tool by naming the constraint. The claude-api skill has three related workflows. `latency-optimize` applies when response time, and not spend, is what limits you. `cost-optimize` is the holistic pass for lowering spend, and it runs the prompt audit under input hygiene. `prompt-audit` by itself reviews only prompts, skills and tool descriptions. From your letter, `latency-optimize` sounds like the next stop for the chat path.